Mei, a data analyst at a Claude Enterprise organization, is laying out spreadsheet columns for role lookups that a colleague will run. She needs to know what a successful answer looks like.

The lookups use the Claude API's beta Get RBAC Role endpoint, `GET /v1/organizations/rbac_roles/{rbac_role_id}`, part of the RBAC (role-based access control) Roles API for Claude Enterprise organizations only. Its example HTTP 200 response is:

```json
{
  "id": "rbac_role_016J8xVtKpDq3Wy9ZmN2hR4s",
  "created_at": "2024-10-30T23:58:27.427722Z",
  "display_name": "Project Editor",
  "source": {
    "type": "built_in"
  },
  "type": "rbac_role",
  "updated_at": "2024-10-30T23:58:27.427722Z"
}
```

Six fields appear at the top level: `id`, `created_at`, `display_name`, `source`, `type` and `updated_at`. The top-level `type` is `"rbac_role"`. Mei can draft her columns from these six names.